When many teams contribute Agent Skills, an enterprise admin needs to find out who maintains a given Skill, what workflow it serves, and which version is deployed right now. The admin also needs to see what it depends on (required packages, external services, or MCP servers) and when it was last evaluated, with what outcome. The recommended place for these answers is an internal registry that the organization keeps itself, covering every Skill under purpose, owner, version, dependencies, and evaluation status. Skill names should also follow one set of conventions organization-wide.